`client.beta.organization.telemetryDestinations`, a beta resource of the Anthropic TypeScript SDK, has three methods that act on one telemetry destination at /v1/organizations/telemetry_destinations/{destination_id}. `retrieve` uses GET and `update` uses POST, and both return a `BetaTelemetryDestination`. `delete` uses DELETE and returns a `BetaDeletedTelemetryDestination`. All three take `destinationID` first and an object of request parameters second. The variable `client` below is an SDK client.

```ts
await client.beta.organization.telemetryDestinations.retrieve(destinationID, { ...params });
await client.beta.organization.telemetryDestinations.update(destinationID, { ...params });
await client.beta.organization.telemetryDestinations.delete(destinationID, { ...params });
```